"I listed the permission, so the agent has it," a developer at a pet-boarding chain tells a teammate about their complaint-reading agent. The teammate isn't convinced, and she is right.

The agent calls its MCP server through a workload authorization grant (WAG), a beta feature of Claude Managed Agents available by request. The optional `scope` field on the `wag` credential lists the OAuth scopes to request, separated by spaces:

```json
{
  "type": "wag",
  "mcp_server_url": "https://mcp.example.com/mcp",
  "scope": "tickets:read"
}
```

That value is a request, and the authorization server determines which scopes to grant. If the agent needs no scopes, the developer can remove the field, but then the authorization server either applies its default scope or refuses the request. The field is immutable, so a different scope means replacing the credential.